**Suppose a serious vulnerability turns up in a deprecated MCP feature. Are we all stuck with it for a full year?**

Not necessarily. SEP-2596 (created 2026-04-17), the Model Context Protocol's feature lifecycle and deprecation policy, has an expedited removal path that MAY shorten the twelve-month minimum deprecation window. It applies when the feature presents an active security risk, which the policy defines as a vulnerability with a published security advisory or documented in-the-wild exploitation for which no in-place mitigation exists.

A lower limit still holds. The shortened window MUST leave at least ninety days between the feature becoming Deprecated and its earliest removal. Shortening the window also takes Core Maintainer approval under the governance decision process.